Anyone working on authorization in the Model Context Protocol (MCP) can match a topic to one of six Specification Enhancement Proposals (SEPs), each Standards Track and Final. For the OAuth client credentials flow, read SEP-1046 (created 2025-07-23). URL-based client registration through OAuth Client ID Metadata Documents is in SEP-991 (2025-07-07), and enterprise IdP policy controls in OAuth flows are in SEP-990 (2025-06-04). RFC 9728 alignment of Protected Resource Metadata is SEP-985 (2025-07-16), OIDC-flavored refresh token guidance is SEP-2207 (2026-02-04), and the recommended issuer `iss` parameter in auth responses is SEP-2468 (2026-03-25).